Two caches stay intact when tools load on demand in the Claude API on Claude 5.5 and earlier models. The prompt cache is kept because deferred definitions never enter the system-prompt prefix. The grammar cache for strict mode is kept because grammar construction draws on every tool in the list, including those not yet discovered through tool search. Marking a tool with `defer_loading` thus operates independently of grammar construction on those models.